At an architecture studio, office manager Henrik hands a contractor a list of Slack conversations to clear from Claude's records. Most go through, but two are rejected with a 400. One of them is a private chat among four partners and was never a regular channel.

The contractor is using Remove Slack Channel, the Claude API's beta endpoint for Claude Tag at `DELETE /v1/organizations/claude_tag/slack_channels/{id}`. It returns 400 for a group direct message, which explains the partners' chat. It also returns 400 for a channel that holds configuration this API does not manage, which may explain the other rejection. A third cause shares the status: the request is refused with `error.details.error_code` `slack_channel_enabled` while `enabled` resolves to `true`. The contractor checks for that code, because setting `enabled` to `false` on the channel addresses that case.